**I've been burned by CKEditor setups before: versions that didn't line up, errors under server-side rendering. I gather the CKEditor plugin for Claude is meant to watch for exactly that sort of thing. Is that right?**

That matches what its listing claims. According to the Claude marketplace listing, the CKEditor plugin encodes CKEditor's official best practices for CKEditor 5 and guards against common pitfalls. The examples it gives are mismatched package versions, deprecated import patterns, duplicate imports and SSR (server-side rendering) hydration errors. Both problems you describe appear on that list. The listing offers these four as examples of the pitfalls it covers.